**Q: Participant randomized to the intervention arm but actually given control. Which arm counts in the clinical-trial-protocol skill's main efficacy analysis?**

The intervention arm, when the analysis uses the Intent-to-Treat (ITT) population. Anthropic's clinical-trial-protocol skill (anthropics/life-sciences) defines ITT as all randomized participants, analyzed according to their treatment assignment as randomized, regardless of the treatment they actually received. Everyone who undergoes randomization is included, and there are no exclusions.

ITT is the skill's primary population for efficacy analyses, for two stated reasons: it is a conservative approach, and it preserves randomization. A protocol can instead specify a Modified Intent-to-Treat population, limited to randomized participants with at least one dose, as the primary one.